An AI agent that needs a person's approval, feedback or input has to be able to reach that person, whether on Slack, by email, over SMS or through another channel. Providing an API and SDK for that purpose became the full focus of Dexter Horthy's startup once it joined Y Combinator's F24 batch. The startup was HumanLayer, according to Anthropic's November 17, 2025 profile.